# Decision guide: include a skill or a root file in REVIEW.md

Claude Code's Code Review can bring outside guidance into the root `REVIEW.md` in two ways, and both work only when `REVIEW.md` is read from a protected branch. A line such as `@review-api.md` is replaced by the contents of a file saved beside `REVIEW.md`, which suits rules kept elsewhere or a `REVIEW.md` that has grown long. A line such as `@.claude/skills/api-review/SKILL.md` includes a skill committed to the repository.

| Situation | Choice |
| :- | :- |
| The guidance comes from a bundled, personal, or plugin skill | Copy it into a file beside `REVIEW.md`. |
| It sits under `.claude/`, but not at `.claude/skills/<folder>/SKILL.md` | Copy it into a file beside `REVIEW.md`. |
| `SKILL.md` or a folder in its path is a symbolic link | Replace the link with a copy, since the skill must be a regular text file. |
| It excludes findings or caps Nits (minor comments) | Write it in `REVIEW.md` or a file beside it. A skill's text isn't accepted as grounds for either. |
| The team depends on the skill's `!` commands, `$ARGUMENTS`, or links | Copy the guidance to a root file and include that. Rewriting those parts for reviews changes the skill's behavior in Claude Code too. |
| `SKILL.md` is over 30,000 bytes, frontmatter included | Shorten it to 30,000 bytes or less before including it. |

When none of these rows apply, the skill can be included directly. It still counts toward the overall limits of eight files and 150,000 bytes. `REVIEW.md` may hold eight skill lines at most, and writing the same line twice uses two of them.